**Who shrinks the screenshot?**

Your application does. When a display is larger than the model's image limits allow, the capture has to be resized before it goes into a `tool_result`, and the same holds for zoom images. Keep the scale factor, because the coordinates Claude returns are in the pixel space of the resized screenshot and must be mapped back before clicking. The Claude API offers no fallback here: an image over the limit is refused instead of reduced by the computer use toolset, `computer_toolset_20260801`.